To be safe, Fatima's ticket-triage service resends every unanswered message after an interrupt. Transcripts now show the same customer note reaching Claude twice.

The TypeScript Agent SDK gives her what she needs to decide about resending. On Claude Code v2.1.205 or later, `interrupt()` resolves with a receipt whose `still_queued` array holds the UUIDs of user messages pending at that moment. A listed message that isn't cancelled enters the conversation whether or not it gets a response, so resending it delivers it to Claude twice.

```typescript
// q is the Query; sentUuid is a UUID her service enqueued
const receipt = await q.interrupt();
if (receipt && receipt.still_queued.includes(sentUuid)) {
  // do not resend
}
```

Only messages enqueued with a UUID can appear in the list, so the check works only for those.